**Q: We've ended up with several numbers in our Vapi account and, honestly, nobody on the team remembers which agent sits behind which one. Could Claude help us sort out what goes where?**

It can, through Vapi MCP, the Claude marketplace connector that lets Claude work in your Vapi account. Under "Manage phone numbers," the listing says you can see your numbers and which agent each one routes to. Once the connector is added, you can ask Claude to show your Vapi numbers along with the voice agent that each one points to. The connector's phone number tools include `list_phone_numbers` and `get_phone_number`.